**Vaults and MCP credentials in Claude Managed Agents (Ruby SDK)**

Claude Managed Agents, reached in the Ruby SDK through the beta namespace `client.beta`, keeps the description of an MCP server apart from the secrets used to reach it. An agent lists the server in `mcp_servers` with a type, a name and a URL, and no authentication at all. The secrets live in a vault, which is a container of credentials, and a session gains access to them by naming the vault in `vault_ids` when it is created.

A vault starts with a display name and can carry metadata. Its ID begins with `vlt_`.

```ruby
vault = client.beta.vaults.create(
  display_name: "Alice",
  metadata: {external_user_id: "usr_abc123"}
)
puts vault.id # "vlt_01ABC..."
```

The `metadata` hash holds a key such as `external_user_id`, here with the value `"usr_abc123"`.

Credentials are added in a second call, `client.beta.vaults.credentials.create`. It takes the vault's ID first, as a positional argument, followed by `display_name:` (for example `"Alice's Slack"`) and an `auth:` hash that describes the credential.

The session is where the two halves meet. Given an existing `agent` and `environment`, this call attaches the vault whose credentials cover the agent's MCP server URLs:

```ruby
session = client.beta.sessions.create(
  agent: {type: "agent", id: agent.id, version: agent.version},
  environment_id: environment.id,
  async_tools: {type: "enabled"},
  vault_ids: [vault.id]
)
```

Because `vault_ids` is an array, a session can attach more than one vault. Archiving a vault takes a single call with its ID: `client.beta.vaults.archive(vault.id)`.